**The thinking text I get from Claude Opus 4.6 looks far shorter than my `budget_tokens`. Am I measuring the wrong thing?**

Probably. In manual extended thinking (`thinking: {"type": "enabled", "budget_tokens": N}`), the budget applies to Claude's full thinking. What Claude Opus 4.6 returns by default in a `thinking` block is a summary, and the budget doesn't describe that summary, so comparing its length to `N` tells you little.

The number is also looser than the name suggests. `budget_tokens` sets a target for the tokens Claude uses for thinking and isn't a strict cap, so code shouldn't treat it as a guaranteed limit. This applies to models that accept the manual mode. Claude 4.7 and later models return a 400 error for it.